A team that wants Claude's activity feed in the SIEM (security information and event management system), data lake, and archive it already runs does not have to build custom collectors. Brava Security pulls the feed via the Claude Compliance API, which is available to Claude Enterprise plans and Claude Platform customers, then routes it to those destinations and keeps it searchable for investigations. That single feed serves four purposes: governance, retention, insider risk, and monitoring.